Later steps of an enterprise Claude Cowork deployment stall when the right people are brought in late, so they should be identified before work starts. Each data source (M365, Slack, Google Workspace) needs its own connector owner. Deploying centrally calls for an MDM admin. A DNS admin and an identity provider (IdP) admin are needed as well, although this is already done on Claude Enterprise. Someone should also confirm who holds the organization's single Primary Owner role. These people belong to the rollout team.